AI Fluency for Scientists is a Claude Academy course, in beta, that teaches scientists how to approach their work in an AI-fluent way. Its audience is working scientists in the life sciences, whether their work is at the bench, computational or clinical, and it requires no prior AI experience. The course contains 40 lessons and takes about 3 hours in total. Individual lessons run from 2 to 7 minutes, and most of them are hands-on exercises carried out in Claude. It does not award a completion badge.